**Two traps for a script that deploys Managed Agents configuration**

A deploy script for Claude Managed Agents can go wrong twice. First, it may see differences that aren't real, because reading an agent can return fields and defaults that the script never sent; limit the comparison to the fields you set. Second, it may loosen a custom tool with no warning: a tool that had `always_ask` or `auto` returns to `always_allow` if the update lists it without the policy. The reason is that updates replace `tools`, so every custom tool in the update must carry its `permission_policy` again.